**Charging a request to your customer**

For a beta `POST /v1/messages` call to be paid by a customer rather than by the calling organization, two conditions must hold: the customer has linked an Anthropic organization to their user profile, and has allowed your organization to bill it. Failing either one leads to rejection; the charge does not fall back to you. Name the profile in the `anthropic-user-profile-id` header and send this `billing_policy` value in the body:

```json
{"type": "billing_policy", "bill_to": "user_profile"}
```